The status table of a `/claude-api hillclimb` eval run has one row per round, and round 0 is the baseline. Its columns are round, a one-line change, test, train, s/turn, output tokens, tool calls, `$/run` and spend. After the baseline, output tokens, tool calls and `$/run` carry a multiplier against baseline, as in this example:

```markdown
| round | change (one line)   | test | train | s/turn | out toks   | tool calls      | $/run        | spend |
|-------|---------------------|------|-------|--------|------------|-----------------|--------------|-------|
| 0     | baseline            | 0.62 | 0.60  | 19.8   | 480        | 3.1             | $2.60        | 2.60  |
| 1     | when-to-search rule | 0.70 | 0.73  | 19.5   | 492 (1.0×) | 4.2 (1.4×) (up) | $2.97 (1.1×) | 9.70  |
```

A line beneath names the best round so far and the next change to try.